Not every latency investigation of a Claude API application ends in a speedup. Sometimes the gap between two timings is small enough that normal variation could explain it, and the honest verdict is "can't tell". At other times the finding is that the application should stay as it is, which is reported as "no changes recommended". The `/claude-api latency-optimize` workflow in the claude-api skill counts each of these as a result in its own right.